Client SDKs for the Claude API exist in eight languages: Python, TypeScript, C#, Go, Java, PHP, Ruby, and Rust. The Rust SDK is in beta, and it is the only one of the eight marked that way. An overview of the client SDKs is published at `https://platform.claude.com/docs/en/cli-sdks-libraries/overview`.